**Q: The service I want isn't in the Connectors Directory. Am I stuck?**

No. Claude can connect to a Model Context Protocol (MCP) server that the Connectors Directory doesn't list, and there are two routes. The first is to add a remote server by its URL, which makes it a custom connector. The second, available in Claude Desktop, is a desktop extension, which runs the MCP server on your own computer. Choose based on what you have in hand: a server URL points to the custom connector, and an extension points to the local install. Keep in mind that custom connectors allow connections to unverified services where Claude can access things and take actions, so review the security and privacy guidance before you add one.